**How do I find out what a given hillclimb round changed?**

*Round 2 of the loop on my Claude app moved the score and I'd love to see both the edit and the reasoning behind it. Where do I look?*

Open `v2/` in the working directory. Each round of the `/claude-api hillclimb` loop gets its own folder (`v1/`, `v2/`, and so on) with these contents:

```
v2/
  change.md
  change.patch
  results.jsonl
  summary.json
  traces/<id>_rep<k>.json
```

`change.md` says what changed and why, and comes from the analyzer that proposed the change. `change.patch` is the actual diff applied to the codebase. The other files are that round's results, summary header and full transcripts.